The `authorization_servers` field in a Model Context Protocol (MCP) server's Protected Resource Metadata document, the RFC 9728 document that indicates authorization server locations, is not limited to a single entry. It can define multiple authorization servers. When it does, the 2026-07-28 MCP specification places the responsibility for selecting one on the MCP client. The client makes that selection according to the guidelines in RFC 9728 Section 7.6, titled "Authorization Servers".